`claude-opus-4-8` is an example of a plaintext advisor for the beta advisor tool in the Claude Messages API: its guidance to the executor model, which performs the task, can be read by your application. Picking one is the only way to see the advice, and the executor must accept it as a partner. That isn't always possible, because certain executors pair only with advisors whose output is encrypted.

```json
{"type": "advisor_20260301", "name": "advisor", "model": "claude-opus-4-8"}
```